Letting `claude-opus-5-6` read a linked page while stopping it after five fetches in a turn takes a tool entry with three fields in the Python SDK's `client.messages.create`. The dated version string belongs in `type`, the undated `web_fetch` belongs in `name`, and the number 5 belongs in `max_uses`. With a resumption token (Resumable Messages, beta), that number bounds each request rather than the turn.

```python
import anthropic

client = anthropic.Anthropic()

response = client.messages.create(
    model="claude-opus-5-6",
    max_tokens=4096,
    messages=[
        {
            "role": "user",
            "content": "What is the main argument of https://example.com/article?",
        }
    ],
    tools=[{"type": "web_fetch_20250910", "name": "web_fetch", "max_uses": 5}],
)
print(response)
```